How often does the agent behind a hiking-trail conditions digest go out to the web? The developer wants that number per run and has started tallying tool calls by hand while a job is in progress.

On Claude Managed Agents the tally is already kept. Every session, which is one running instance of an agent, carries a cumulative `usage` object. Alongside the token counts, it contains `server_tool_use`, holding the request counts for web search and web fetch. Reading `usage.server_tool_use` therefore shows how many searches and fetches the session has made so far.

For a quick check from a shell, the `ant` CLI fetches the session by its ID:

```sh
ant beta:sessions retrieve --session-id "$SID"
```

The developer then looks under `usage` in the result. Because the figures are cumulative, they cover the session's whole life up to that moment and not only its latest turn.